**A `--plugin-dir` copy can't override organization policy**

When an administrator's managed settings turn a Claude Code plugin on or off by name, starting `claude` with `--plugin-dir` pointing at your own copy of that plugin doesn't get around the decision. The copy is ignored whether the policy enables the plugin or disables it. Open `/plugin` and check the **Errors** tab, where the case is recorded as `--plugin-dir copy of "<name>" ignored: plugin is locked by managed settings`.